**Default of Allow members to add previous Claude Science app work on Team**

On Team, **Allow members to add previous Claude Science app work** is on unless the admin had turned off the standalone app's setting "Allow members to access Claude Science work previously saved on their computer." Whichever state it inherited, it starts on the first time the admin goes through Claude Science **Set up**, so an admin who doesn't want it has to turn it off there. These defaults don't apply to Team organizations with HIPAA, FERPA, customer-managed encryption keys (CMEK), zero data retention for Claude Code, or an unsupported data and compliance configuration.